**Decision guide: choosing a security control with the "impossible, not tedious" test**

Anthropic's guide on Zero Trust for AI agents offers one question for evaluating any control it describes: does this make the attack impossible, or just tedious? The test informs every tier recommendation in the guide.

**If the control's value comes from friction, expect it to weaken.** The guide names four mitigations that rely on friction rather than a hard barrier:

- extra pivot hops
- rate limits
- non-standard ports
- SMS-based MFA (multi-factor authentication)

These degrade significantly against an adversary that can grind through tedious steps at scale. The guide's reasoning is that agentic attackers have unlimited patience and near-zero per-attempt cost.

**If the control is a hard barrier, it survives the test.** According to the guide, the controls that pass share a pattern:

- hardware-bound credentials
- expiring tokens
- cryptographic identity
- network paths that do not exist, rather than paths that are merely inconvenient

**If the answer is unclear, favor removal.** The guide's advice for doubtful cases is to "prefer a control that removes a capability over a control that throttles it."

Two of the listed items show the distinction. A rate limit throttles an attacker's attempts, which makes the attack slower and more tedious while leaving it available. A network path that does not exist takes the capability away altogether.